**Will the session create call reject a bad MCP credential? I'd like to catch that in my error handler.**

It won't. In Claude Managed Agents, a vault (the store for credentials that Anthropic manages on your behalf) can hold a credential that is invalid for one of the agent's declared MCP servers, and a request like this one still creates the session successfully:

```json
{
  "agent": "agent_abc123",
  "environment_id": "env_abc123",
  "vault_ids": ["vlt_abc123"]
}
```

The problem is reported through the session's events: a `session.error` event describes the MCP auth failure. An error handler wrapped around session creation therefore won't see it. Put the check in the code that consumes session events and watch for `session.error` there.